The tier advancement process in SEP-1730, the Model Context Protocol (MCP) SDK tiering proposal created on 2025-10-29, has five steps:

1. Self-assessment: maintainers evaluate their SDK against the tier criteria.
2. Application: they submit a tier advancement request with evidence.
3. Review: the community reviews it for two weeks.
4. Validation: automated conformance testing and GitHub issue statistics are checked.
5. Decision: the MCP maintainers assign the tier.

SEP-1730 has Final status and records the process as accepted.